An engineer at a property management company already sends basic text requests to Claude through Vertex AI. Her next questions are what to do with tenants' photos, how to tie answers back to lease documents, and what to do about a long prompt that she sends again and again. The "Features of Claude" module of the Claude Academy course "Claude with Google Cloud's Vertex AI" has lessons on these topics. It begins with Extended thinking, then Image support and Citations. Three lessons are devoted to caching: Prompt caching, Rules of prompt caching, and Prompt caching in action. The module comes right after the Retrieval Augmented Generation quiz, and it ends with its own quiz on features of Claude.